**Contextual Embeddings in Anthropic's Claude Cookbooks**

Retrieval-augmented generation, usually shortened to RAG, is a way of enhancing Claude's capabilities with domain-specific knowledge. In traditional RAG, documents are typically split into smaller pieces, called chunks, so that they can be retrieved efficiently. Contextual embeddings change one step in this process: relevant context is added to each chunk before that chunk is embedded.

Anthropic teaches the technique in a guide titled "Retrieval Augmented Generation with Contextual Embeddings." The guide belongs to the Capabilities section of the claude-cookbooks repository on GitHub and is found in the directory `capabilities/contextual-embeddings`. Its stated aim is to show how to improve RAG performance with this method.

The order of operations defines the technique. Context is attached first and embedding comes second, and the step is applied to every chunk.

Three items make up the directory. The notebook `guide.ipynb` is the main tutorial. A folder named `data/` holds the data files used for examples and testing. A second folder, `evaluation/`, contains evaluation scripts that use Promptfoo, and the instructions for evaluation are written in `evaluation/README.md`. A reader therefore finds the lesson, its sample data and its evaluation scripts together in one directory of the repository.